# Worked example: labeling a session's messages by origin (Python Agent SDK)

**Goal.** Print each message of the most recent session with a label showing whether it came from the main session, a top-level subagent, or a nested subagent (a subagent whose parent is another subagent). The script uses the Python Agent SDK (`claude_agent_sdk`) and needs version 0.2.140 or later, because it reads `parent_agent_id`.

**What is available.** `get_session_messages()` returns `SessionMessage` objects with six properties: `type` (`"user"` or `"assistant"`), `uuid` (the message's unique identifier), `session_id`, `message` (raw content, typed `Any`), `parent_tool_use_id` and `parent_agent_id`. The last two determine the label.

- `parent_agent_id` contains the parent subagent's agent id when a nested subagent produced the message. For main-session messages and top-level subagent messages it is `None`.
- `parent_tool_use_id` contains the id of the spawning `Agent` tool-use block on subagent messages. For main-session messages it is `None`.

**The script.** `list_sessions(limit=1)` supplies the newest session, and its ID goes to `get_session_messages()` once the list is known to be non-empty.

```python
from claude_agent_sdk import list_sessions, get_session_messages

def origin(msg):
    if msg.parent_agent_id is not None:
        return f"nested subagent (parent {msg.parent_agent_id})"
    if msg.parent_tool_use_id is not None:
        return f"subagent (spawned by {msg.parent_tool_use_id})"
    return "main session or older session"

sessions = list_sessions(limit=1)
if sessions:
    for msg in get_session_messages(sessions[0].session_id):
        print(f"[{msg.type}] {msg.uuid}: {origin(msg)}")
```

**Why this order.** The nested test is the more specific one, so it runs first. The final label is hedged on purpose: older sessions have `None` in both fields, so two `None` values alone do not establish that a message belongs to the main session.